**Experienced admin here. If a tier's Limit or Sort order changes in Claude for Government, do existing seat holders get reshuffled?**

No. In Claude for Government, people who already hold a seat stay on their seat tier when a tier's **Limit** (its allocated number of seats) or **Sort order** changes. Sort order plays its part when someone joins the organization: if no group-mapped tier and no **New members start here** tier applies, the newcomer gets the tier with a Limit, a free seat and the lowest Sort order. The change to be careful with is mapping directory groups to tiers, because that can move some people who already have a seat onto a different tier.